**My refusal counter shows several hits for what looks like one refusal. I add one for every idle event that mentions it in `stop_details`. What am I doing wrong?**

You're counting repeats. In a Claude Managed Agents session with async tools (beta), a thread goes idle with `requires_action` after a refusal if a script's call is waiting on you. That event reports the refusal in `stop_details` (`stopDetails` in Java and PHP, `StopDetails` in C# and Go), even if the refusal gave neither a category nor an explanation.

Idle events that follow can report the same refusal again until the next model request. Treat those repeats as one refusal in your count.